No scripts are involved when a gardening magazine's research tool has Claude digest soil studies for a feature article, so the developer assumes structured progress tracking is only for programming jobs. In Agent Skills, where a `SKILL.md` file holds instructions for Claude, the checklist pattern works for any complex, multistep process, including analysis that needs no code. A research synthesis workflow looks like this:

````markdown
Copy this checklist and track your progress:

```
Research Progress:
- [ ] Step 1: Read all source documents
- [ ] Step 2: Identify key themes
- [ ] Step 3: Cross-reference claims
- [ ] Step 4: Create structured summary
- [ ] Step 5: Verify citations
```
````

Prose under each step says what to do. Step 3 verifies that each major claim appears in the material and notes which document supports it. Step 5 checks that every claim references the correct document and sends Claude back to Step 3 if citations are incomplete.